**Style reference: font and fill colors in the lbo-model skill**

Two color systems appear in the lbo-model skill, the instructions for completing Excel leveraged buyout (LBO) templates in the model-builder plugin of Anthropic's anthropics/financial-services repository. Font colors say what kind of content a cell holds. Fill colors are the cell backgrounds. The systems are separate and work together.

*Font colors*

- **Blue (0000FF)** marks hardcoded inputs, meaning typed numbers that reference no other cell.
- **Black (000000)** marks any formula that uses operators or functions, such as `=B4*B5`, `=SUM()` or `=-MAX(0,B4)`.
- **Purple (800080)** marks a direct link, with no calculation, to a cell on the same tab, such as `=B9` or `=B45`.
- **Green (008000)** marks a link to a cell on a different tab, such as `=Assumptions!B5` or `='Operating Model'!C10`.

*Default fills, used unless the user or the template specifies otherwise*

- Section headers, such as Sources & Uses or Operating Model, take dark blue `#1F4E79` with white bold text.
- Column headers, such as Year 1 and Year 2, take light blue `#D9E1F2` with black bold text.
- Input cells take light grey `#F2F2F2` or plain white.
- Formula cells are white with no fill.
- Key outputs, such as IRR, MOIC and Exit Equity, take medium blue `#BDD7EE` with black bold text.

The whole palette is three blues, one grey and white. Greens, yellows, reds and multiple accents are excluded from fills, although green and purple remain in use as font colors for links. An input cell may stay white because the blue font is the signal and its fill is secondary. When a template uses its own colors, Claude is told to follow the template instead of this palette.